Authority to set up technology for a school or district, and an email address issued by that school or district, are what an applicant needs. A personal email address doesn't satisfy the second requirement. The institution itself has to be a K-12 school or district in the United States. Those are the eligibility rules for applying for a Claude for Teachers organization.